A Claude Code mod, a plugin of JavaScript or TypeScript event handlers that changes how Claude Code looks and behaves, can be obtained in three ways. You can use one you already have, since some of Claude Code's own features, such as `/diff`, are mods. You can make one, either by describing what you want in a Claude Code session so that Claude writes it, or by writing it yourself. Or you can install one.